**Q: No language preference. Which framework for a new MCP server?**

Use the official TypeScript SDK, published as `@modelcontextprotocol/sdk`. The `build-mcp-server` skill in Anthropic's mcp-server-dev plugin lists it as the default choice for TS/JS servers and gives two reasons: it has the best coverage of the MCP (Model Context Protocol) spec, and it is first to get new features.

It is one of two frameworks the skill tells Claude to recommend. The other is FastMCP 3.x, for users who prefer Python or are wrapping a Python library. The skill acknowledges that other frameworks exist but says these two have the best MCP-spec coverage and Claude compatibility.